# How to Validate an MCP OAuth Credential in a Managed Agents Vault

The beta Claude API for vaults can validate an MCP OAuth credential. Its types call this check a validation probe, and several of them describe what the probe found.

**Step 1: Send the request.** Use `POST`, with the vault's ID and the credential's ID in the path.

```
POST /v1/vaults/{vault_id}/credentials/{credential_id}/mcp_oauth_validate
```

**Step 2: Read the overall verdict.** The `BetaManagedAgentsCredentialValidationStatus` type sums up the probe in one of three values: `"valid"`, `"invalid"` or `"unknown"`. Code that reads the verdict has three cases to cover, not two.

**Step 3: Look for the step that failed.** The `BetaManagedAgentsMCPProbe` object describes the failing step of an MCP validation probe.

**Step 4: Check the refresh attempt.** When a refresh-token exchange is attempted during validation, its outcome is described by `BetaManagedAgentsRefreshObject`. The object's `status` field takes one of four values:

- `"succeeded"`
- `"failed"`
- `"connect_error"`
- `"no_refresh_token"`

**Step 5: Open the captured response when the refresh failed.** The same object has an `http_response` field, which is either a `BetaManagedAgentsRefreshHTTPResponse` or null. That type represents an HTTP response captured during a credential validation probe, and here it holds the error response from the token endpoint. The field is populated only when `status` is `failed`, so a status of `"succeeded"`, `"connect_error"` or `"no_refresh_token"` comes without a captured response to inspect.